The office manager of a small firm in Dublin handles its policy paperwork. She has been asked whether an attorney reviewed a fix before she marks it resolved. The firm has no attorney, and she does not know where to look for one.

The gap-surfacer skill in the regulatory-legal plugin of Anthropic's claude-for-legal repository addresses this in the message it has Claude show non-lawyers before they close a gap or certify compliance. It calls the professional regulator's referral service the fastest starting point for finding a lawyer, and names the body by jurisdiction:

- United States: the state bar
- England & Wales: the SRA or the Bar Standards Board
- Scotland, Northern Ireland, Ireland, Canada or Australia: the Law Society
- anywhere else: the jurisdiction's equivalent

In Ireland she would start with the Law Society's referral service, taking along the brief that the skill supplies for the attorney.